**It worked for a friend at another company**

An engineer at a personal-finance coaching app can't fetch a flagged message that the app sent with a user profile. A friend at another company says she reads such messages without trouble, so he suspects a bug.

The difference lies in the credential. On Claude Platform, the Safety Cases API (beta, part of the Compliance API) reads messages listed in a Safety Case, Anthropic's notice about flagged messages. For a message sent with a user profile, an access token can't read it, and the request returns a 404 error. Some Enterprise Admin API keys can read it, but only in some organizations. His script uses an access token, so the 404 is expected, and her success doesn't show that a key in his organization would work. If the workspace has a Case bucket, Anthropic writes the message's Transcript file there.